"Why does Claude keep guessing which customer I mean, when I built a clickable list for exactly this?" asks an engineer on a sales operations team. His tool is described only as searching contacts.

According to the build-mcp-app skill in Anthropic's mcp-server-dev plugin, the tool's description must mention its widget, the interactive component shown inline in chat. The skill explains that Claude only sees the tool description when deciding what to call. Wording such as "Opens an interactive picker" is what makes Claude reach for the tool instead of guessing an ID.

The skill's own `pick_contact` scaffold describes its tool this way:

```typescript
description: "Open an interactive contact picker. User selects one contact.",
```

The engineer's fix is to rewrite his description so it says that a picker opens and what the user does in it.